**The tool-result user message can also carry the user's words**

In a Claude API tool loop, the user message that returns `tool_result` blocks also carries anything the user typed while Claude was working. Add those words as a text block after the last `tool_result`, and do it before the message is sent. There is one exception. If the turn also called a server tool that has no result yet, or used programmatic tool calling, the message must contain `tool_result` blocks and nothing else. In that case the typed words go in the next user message.